**Q: Zoho COQL query returns `SYNTAX_ERROR: missing clause`. What's missing?**

The `where` clause. Anthropic's Small Business plugin documents this in `crm-of-record.md`: every query in COQL, Zoho CRM's query language, needs a `where`. This query fails with that error:

```sql
select Deal_Name, Amount from Deals limit 12
```

The file's fix is to give the query a permissive clause rather than assume it is malformed. It offers two examples:

```sql
where Amount > 0
```

```sql
where Lead_Status != 'Not Qualified'
```

The first uses a deal field and the second uses a lead field.